The code `linked_organization_spend_limit_reached` comes back from the Claude Messages API (`POST /v1/messages`) with HTTP status 402, in the `error.details.error_code` field. It concerns the organization linked to the request's user profile, the profile named in the `anthropic-user-profile-id` header. That organization has either reached a spend limit that it set itself or lacks credit for the request. The response leaves open which of the two applies.